**localhost and 127.0.0.1 are the same thing, right? I registered `http://localhost/callback` for Claude Desktop on 3P's Workforce Identity sign-in.**

Most IdPs don't treat the two as interchangeable, and Claude Desktop uses `127.0.0.1` by default when signing in to Google Cloud's Agent Platform (formerly Vertex AI). Register the redirect URI with `127.0.0.1`, for example `http://127.0.0.1/callback`. The exception is an IdP that accepts only `localhost` in a registered redirect URI. In that case, set the `redirectHost` field of `inferenceVertexWorkforceOidc` to `localhost` and register `http://localhost/callback`. If you also fix the port through the `redirectPort` field, register `http://localhost:<port>/callback` with that port instead.